# Comparing Five Context Connectors in the Product Management Plugin

Several of the MCP connections (links from Claude to outside tools) included in Anthropic's product-management plugin carry information about a product, its users and its team. The plugin's README, in the knowledge-work-plugins repository, assigns each one a category and a purpose.

| Category | Included tool(s) | Context supplied |
|---|---|---|
| Product analytics | Amplitude, Pendo | Usage data, metrics, behavioral analysis |
| User feedback | Intercom | Support tickets, feature requests, user conversations |
| Meeting transcription | Fireflies | Meeting notes, discussion context |
| Knowledge base | Notion | Existing specs, research, meeting notes |
| Design | Figma | Design context, handoff |

**Analytics and feedback.** Amplitude and Pendo both sit under product analytics, the only category in this table with two tools. They cover usage data, metrics and behavioral analysis. Intercom fills the user feedback slot and deals with what users send or say, namely support tickets, feature requests and user conversations.

**Fireflies and Notion.** Meeting notes appear in the purpose of both connections, but the surrounding material differs. Fireflies is the meeting transcription tool and pairs meeting notes with discussion context. Notion is the knowledge base, where meeting notes stand alongside existing specs and research.

**Figma.** The design category overlaps with none of the others in its stated purpose. Its one connection, Figma, is listed for design context and handoff.